Moni, the Claude-powered AI assistant that Lotte Homeshopping uses for quality assurance and partner support, launched in October 2024. At the start it focused on fashion partners. As of January 2025, according to Anthropic's case study, the Korean home shopping company had expanded Moni to additional product categories, including home appliances and discretionary items.